**Does an early advisor call pay for itself on cheap coding runs?**

*We picked Claude Haiku 4.5 to keep costs down. Pulling in a pricier model before any code exists feels wasteful.*

On coding workloads that early consult is reliably worth its cost. The Claude API's advisor tool (beta) lets Haiku 4.5, as executor, get a plan from a higher-intelligence advisor model, but by default Haiku 4.5 calls conservatively. Anthropic's Haiku coding system prompt block pushes the call forward with lines such as:

```text
Call advisor BEFORE substantive work -- before writing, before committing to an interpretation, before building on an assumption.
```

A close variant raised Haiku pass rates on an internal coding benchmark by roughly 7.5 percentage points over the built-in default. The block costs accuracy on lookup-heavy work, about 4 points on an internal browse-comprehension benchmark, so keep it to predominantly coding or write-task workloads.